**Q: I restarted my copy of the Claude Cookbook's Slack data analyst bot, and now it ignores replies in older threads. Why?**

The link between each Slack thread and its Claude Managed Agents session lives in a plain Python dictionary, which starts empty each time the bot starts:

```python
thread_sessions: dict[str, str] = {}  # thread_ts -> session_id

# after creating a session:
thread_sessions[thread_ts] = session.id
```

The bot's reply handler skips any message whose `thread_ts` (the Slack thread timestamp) isn't a key in `thread_sessions`, so threads begun before the restart no longer match. Persist the mapping to a database so that conversations survive bot restarts. Sessions stay open for replies, and the recipe's advice for production is also to archive sessions when their threads go stale.